# Three client mistakes under MCP 2026-07-28, with fixes

Each mistake below comes from a Model Context Protocol (MCP) client handling a follow-up request badly. The rules are those of the 2026-07-28 revision of the specification, and the snippets are plain Python with local variable names.

**Stopping on an empty cursor.** A pagination cursor marks a position in a long list of results.

```python
# Wrong: "" is falsy, so the loop ends early
if not cursor:
    done = True

# Right: only an absent cursor ends the loop
if cursor is None:
    done = True
```

The revision clarified that the empty string counts as a valid cursor. Clients MUST NOT take it to mean that the results have ended.

**Asking only for the challenged scopes.** In the step-up authorization flow, a server challenges the client for scopes that an operation needs.

```python
# Wrong: drops what was requested before
scopes = set(challenged)

# Right
scopes = set(previously_requested) | set(challenged)
```

SEP-2350 placed scope accumulation on the client, which requests the union of its earlier requested scopes and the newly challenged ones. A server is not required to repeat previously granted scopes in its challenge.

**Waiting for an elicitation to announce its end.** A client that sends a user through an out-of-band URL mode elicitation and then waits for a server-initiated completion signal will receive none. Under the Multi Round-Trip Requests pattern, in which a server returns an interim result and the client resends its request, the client discovers the outcome by retrying the original request. A server that must match those retries to one elicitation encodes an identifier of its own in `requestState`.